**My multi-window setup has two pages in front at once. Can the state report mark both as active?**

No. For a driver built on the browser toolset (beta in the Python and TypeScript SDKs), exactly one tab must be active whenever any tab is open. Two more tab rules apply. The report that `_browser_state` (TypeScript: `browserState`) returns has to list every open tab, including those in the background. And every member, or browser action, that takes a `tab_id` must act on the tab which that ID names, whichever tab is active. Beyond these, the API puts limits of its own on the `browser_state` report.